An operations lead at a logistics firm has been asked to plan AI training for several departments at once. The analysts talk problems through with Claude, the engineers write software, one group lives in Slack, and another is adding AI to the company's own customer app. He has started a spreadsheet of unrelated links, one tab per department.

A single site can replace much of that spreadsheet. Claude Academy (academy.claude.com), Anthropic's free education site, has learning material on five Anthropic products: Claude, Claude Cowork, Claude Code, Claude Tag, and Claude Platform. He can send the analysts to the Claude material, the engineers to Claude Code, the Slack group to Claude Tag, and the app builders to Claude Platform. Staff who want to hand off a task and return to the results can study Claude Cowork.